Measurements decide each move away from the starting point on Claude Mythos 5.2 and Claude Fable 5.2. Evals that show unchanged quality with fewer tokens justify going down to `medium` or `low`. A measured improvement on the hardest long-running coding and agentic jobs justifies going up to `xhigh`. Absent such evidence, stay where most of the capability gain has already arrived and above which gains become uneven and task-dependent: the `high` level of Claude Platform's effort parameter.